The card under Claude's reply is one place to add an API key in Claude Science, the set of science plugins in Claude. It shows up when Claude needs a key for a site that one of your plugins uses and you haven't saved that key yet. On Team and Enterprise plans, saving keys depends on an Owner having turned on **API keys for plugins** in **Organization settings > Capabilities** and allowed the site if it was waiting.